**Q: After `quickdesign spy add`, do I have to run separate commands to categorize the brand and pull its ads?**

No. One call to `quickdesign spy add` covers all of it. According to the QuickDesign skill in the claude-plugins-community repository, QuickDesign's backend, which the skill calls the BFF, does three things during that single request. It inserts the brand's row into Spy Brands, QuickDesign's competitor ad library. It categorizes the brand with an LLM, asking Claude Opus 4.6 to pick the most specific of 20 seeded category labels unless you override the choice with `--category <slug-or-uuid>`. It also triggers an initial scrape of Meta Ad Library, and that scrape takes about 10 seconds. The scrape runs inline, which is why the command takes roughly that long to return.